**Worked Example: Looking Up and Removing a User in Anthropic's Organization API**

Suppose an organization has several members and an administrator's script needs to look one of them up and then remove that person, using the Users endpoints of Anthropic's organization API.

The script begins with Get User, which retrieves a member of the organization by user ID. The ID fills the `{user_id}` segment of the path:

```
GET /v1/organizations/users/{user_id}
```

Next, the script calls Remove User on the same path with the `DELETE` method. Since other members remain, the user is not the organization's only member, and the `cannot_remove_last_member` error does not apply.

The `UserRemoveResponse` object defines three fields, shown here with a placeholder for the ID:

```json
{
  "type": "user_deleted",
  "user_id": "<ID of the User>",
  "id": "<ID of the User>"
}
```

In this object, `type` gives the deleted object type. For Users it never varies from `"user_deleted"`, and that value is the default as well. The `user_id` field is a string carrying the User's ID.

The third field, `id`, is a string that always has the same value as `user_id`. Anthropic's documentation marks `id` as deprecated and directs callers to `user_id`, so the script should read the removed user's ID from `user_id` and leave `id` alone.